**Audit checklist for an inherited Claude Managed Agents client with custom tools**

Use this list when you take over an application that answers custom tool calls, meaning tools that your code executes on behalf of a Claude Managed Agents agent.

- [ ] **Read each custom entry in `tools`.** It should have this shape:

```json
{
  "type": "custom",
  "name": "book_meeting_room",
  "description": "Reserve a meeting room for a time slot.",
  "input_schema": {
    "type": "object",
    "properties": { "room": { "type": "string" } },
    "required": ["room"]
  },
  "permission_policy": { "type": "auto" }
}
```

- [ ] **Scan the names.** The prefixes `mcp__` and `ant__` are off limits, as are the names of built-in agent tools such as `read` or `web_fetch`. A request that uses one returns a 400.
- [ ] **Look for an `ant__` tool already saved on the agent.** Such an agent is stuck in two ways. The only update it takes is one whose `tools` leaves that tool out, and creating a session that would run with the tool fails with a 400. Because updates replace `tools`, resend each remaining tool's `permission_policy` in that update.
- [ ] **Inspect what the session tool runner was given.** This SDK helper (Python, TypeScript, Go) runs calls for you. It needs all the custom tools this client answers. On a cloud environment it must not hold the agent toolset, or commands meant for the sandbox also execute on your machine.
- [ ] **Confirm that the runner is the right base.** For a client that real users depend on, it fits when no call needs approval. Policies of `auto` or `always_ask`, calls beyond the runner's 325 seconds, or another language all point to the reference custom tool loop, which exists for Python and TypeScript. Sessions that start workflow runs need a loop that follows runs.